The earlier attempt almost certainly left nothing behind: that is the reading when you repeat a failed plugin creation in the Claude Platform Plugins API and the server accepts it. Had the first request made the plugin, the name would normally be taken in that marketplace and the repeat would be refused with `409 plugin_name_taken`. Use the new response from here on. This is the success outcome of the resend check for Create a plugin.